**For raw audio in a Zoom Meeting SDK bot on Linux, I subscribe to audio first and start raw recording afterward, correct? And does the memory mode matter?**

The order is the reverse. The Linux transcription bot guide in the partner-built Zoom plugin (anthropics/knowledge-work-plugins) says to call `StartRawRecording()` before subscribing to audio.

On memory, the guide does make a recommendation: use heap memory mode, `ZoomSDKRawDataMemoryModeHeap`, for raw data. In its example the mode is chosen in the initialization parameters, before `InitSDK` is called:

```cpp
InitParam init_params;
init_params.strWebDomain = "https://zoom.us";
init_params.enableLogByDefault = true;
init_params.rawdataOpts.audioRawDataMemoryMode = ZoomSDKRawDataMemoryModeHeap;

SDKError err = InitSDK(init_params);
```

The sequence is therefore heap mode at initialization, then `StartRawRecording()`, then the audio subscription.